**Q: We're still scoping our project and I'd love some concrete pictures of what people build with Zoom Virtual Agent. Which use cases does Claude's Zoom plugin describe?**

The `build-zoom-virtual-agent` skill in the partner-built Zoom plugin (GitHub repository anthropics/knowledge-work-plugins) names five high-level scenarios:

- A website campaign launcher with contextual customer attributes.
- Mobile app WebView chat with a native close/handoff bridge.
- External URL handling via a system browser versus in-app browser policy.
- Knowledge-base sync from external systems using a custom API connector.
- A cross-team support flow that escalates from bot to live support with a handoff payload.

The skill also links to a separate scenarios file, `scenarios/high-level-scenarios.md`.